**Q: I'm writing the certificate template for our own root for a Claude Enterprise MCP tunnel. Which X.509 extensions does it need?**

The certificate authority (CA) certificate needs three extensions:

- `BasicConstraints` must be `CA:TRUE` and must be marked critical.
- `KeyUsage` must include `keyCertSign`.
- `SubjectKeyIdentifier` must be present.

Setting `CA:TRUE` alone isn't enough if `BasicConstraints` lacks the critical marking. The `SubjectKeyIdentifier` also matters for server certificates: one that you issue for the MCP tunnel must carry an `AuthorityKeyIdentifier` that matches it. Inspect the extensions on the finished certificate yourself, because a successful upload to the tunnel doesn't prove that the CA meets all the requirements.